How the content is held decides one value in a Claude API citations request. A Files API upload is referenced with `"file"`. A PDF reachable on the web uses `"url"`, a PDF encoded as base64 data uses `"base64"`, and plain text written straight into the request uses `"text"`. The chosen value goes in the `type` field of the `source` object, inside the `document` content block, as in this Python dictionary for an uploaded file:

```python
{
    "type": "document",
    "source": {"type": "file", "file_id": file_id},
    "citations": {"enabled": True},
}
```